# Code review: a to-do pane for a Claude Code mod

The submitted JavaScript hook belongs to a Claude Code mod, a plugin that draws its own pane.

```javascript
let notes = []

on('ui.render', { component: 'Pane' }, async ($, e, next) => {
  const { Box, Text, Button, Input } = $.ui.resolve(e)
  return Box({
    flexDirection: 'column',
    children: [
      Input({ key: 'new-note', onInput: async (value) => { notes = [...notes, value] } }),
      Button({ key: 'clear', label: 'Clear', hotkey: 'c', onPress: async () => { notes = [] } }),
      ...notes.map((note, i) =>
        Box({
          flexDirection: 'row',
          children: [
            Button({ label: 'x', onPress: async () => { notes = notes.filter((_, j) => j !== i) } }),
            Text({ children: [note] }),
          ],
        }),
      ),
    ],
  })
})
```

**Filter by pane.** Start the hook with `if (e.requestId !== 'notes') return next(e)` so that it draws only in its own pane.

**Wrong callback.** `onInput(value)` fires with every change to the field, so this code adds an item on each edit. Use `onSubmit(value)`, which receives the text when the user presses Enter.

**No redraw, no save.** After changing the list, each callback should call `$.ui.invalidate('ui.render')` and then `await $.store.set('notes', notes)`. Claude Code cannot see a module variable change.

**Shared keys.** A `Button` without a `key` takes its label as the key, so all the row buttons become `x`. Give each one its own, such as `key: 'delete-' + i`.

**Invisible hotkey.** In the terminal, the default bracketed button draws in the form `[ Add one ]` and never reveals its hotkey. Either mention the key in the label, as in `'Clear (c)'`, or set `plain: true`, the style that draws like `1: One`. The Desktop app needs no such help, since it puts a small key beside the label (or the children, if present) in both styles. In the VS Code extension only the label shows and the hotkey is inert.